**Choosing which examples to include**

When deciding which examples belong in a prompt for Claude, look to the tricky inputs: the corner cases that might otherwise be handled wrongly. A sentiment classifier for tweets, for example, may need a sarcastic tweet shown with its correct "Negative" label, since the surface wording of such a tweet points the other way. Adding an input/output pair for a difficult case supplies a pattern that Claude can apply to similar inputs. Edge cases like these are where multi-shot prompting, a prompt with multiple examples, shines.